Whether a Claude Code session with no telemetry collector still sends its event records through a chain of hooks depends on who is listening. If the listeners are just the built-in telemetry plugin and the built-in copy of the organization security mod, the chain is skipped. Add another plugin's hook on the same event and the records go through the chain, collector or not. The behaviour follows from `sec-default` hooking `telemetry.log`.